An invoicing tool in PHP asks Claude for a list of line items. Looking at the generated schema, the developer sees only `{"type":"array"}` for `public array $lines`, with nothing about what each element should contain.

For structured outputs, the Claude PHP SDK adds an `items` schema, the definition of each element, only when the element type is a nested `StructuredOutputModel`. That type is declared with `#[Constrained(itemClass: MyModel::class)]` or with a `/** @var MyModel[] */` docblock.

```php
use Anthropic\Lib\Attributes\Constrained;
use Anthropic\Lib\Concerns\StructuredOutputModelTrait;
use Anthropic\Lib\Contracts\StructuredOutputModel;

class LineItem implements StructuredOutputModel
{
    use StructuredOutputModelTrait;
    public string $label;
    public float $amount;
}

class Invoice implements StructuredOutputModel
{
    use StructuredOutputModelTrait;

    #[Constrained(itemClass: LineItem::class)]
    public array $lines;
}
```

Writing `/** @var LineItem[] */` above `$lines` is the alternative. Arrays of scalars such as `string[]` or `int[]` get no `items` schema and are emitted as an unconstrained `{"type":"array"}`.